Before closing out the quarter, an engineer at a crop-monitoring company reviews the job that loads every Claude Compliance API Activity Feed record into a log platform. Colleagues have started recording statements about recommended security settings, and she wants a short list of what could go wrong.

Those statements, called attestations, show up as Security posture activities of type `org_security_control_attestation_updated`. A job that reads the full feed, with no `activity_types[]` filter excluding them, receives them already. Her review has two items:

1. **Unrecognized values.** The handler should pass through any `type` or field value that it does not recognize.
2. **Late activities.** These activities can become queryable later than the feed's usual 1-minute indexing lag, carrying a `created_at` already in the past. A job that asks only for newer activities misses them. Adding a 4-hour look-back re-read and a daily 15-day re-read, deduplicated on `id`, catches them.